**Hi all! Some Code Artifacts I'm pulling through the Compliance API have several files in one version. Can I get them all in a single download?**

Usually, yes. Add `multi_file_format=zip` to `GET /v1/compliance/apps/code/artifacts/{artifact_id}/versions/{version_id}`. That asks for a ZIP archive when the version can't be returned as a single file, which covers versions with more than one file. The archive carries an index named `files.json`; read its `files` and `omitted_files` fields, because some files can be left out even on a `200`.

Claude Docs and Claude Sheets (`artifact_type` of `claude_docs` or `claude_sheets`) are the exception: their versions never arrive as a ZIP. A multi-file version of either gives a `422` `multi_file_unavailable` error regardless. Get the Doc's text or the Sheet's data from `GET /v1/compliance/apps/code/artifacts/{artifact_id}/content?multi_file_format=zip` instead.